A platform engineer wants the whole team's cloud sessions to run on an environment the company hosts itself. He commits its ID to the repository's `.claude/settings.json`, and nothing changes for anyone.

Claude Code is behaving as designed. The `remote.defaultEnvironmentId` setting chooses the default cloud environment for sessions created from the CLI, and a self-hosted environment ID, which begins with `ccpool_`, is ignored in project settings and in local settings (`.claude/settings.local.json`). The rule stops a checked-in file from steering a developer's sessions onto a self-hosted environment that the developer didn't choose.

Three places do accept a `ccpool_` ID: user settings (`~/.claude/settings.json`), managed settings that the organization deploys, and the `--settings` flag. The engineer should move the ID to one of them. To confirm the diagnosis first, he can run `/remote-env`, which shows the value that Claude Code ignored.